# Design note: one verification runbook for Helm and Docker Compose MCP tunnels

Our team runs Claude Enterprise MCP tunnels on both Helm and Docker Compose, each behind an HTTP forward proxy. This note explains how the shared runbook checks the tunnel client, the component that connects to Anthropic.

## Shared pass rules

Two rules cover both platforms, so the runbook states them once. The `relay authenticated` lines, which show that Anthropic accepted the connect token, must list our route names. The log must also contain no `at capacity` line. The search pattern matches both phrases, which means that non-empty output is not a pass: an `at capacity` match marks the result as differing from the expected one on either platform.

## Docker Compose branch

The operator changes to the deployment directory and runs one command.

```bash
docker compose logs tunnel-client | grep -E "relay authenticated|at capacity"
```

The two shared rules are the full set of expected results for this output.

## Helm branch

Helm adds a third expected result, which is `2/2` under `READY` for each pod. It needs its own command before the log search.

```bash
kubectl -n mcp-tunnel get pods -l app.kubernetes.io/component=gateway
kubectl -n mcp-tunnel logs -l app.kubernetes.io/component=gateway -c tunnel-client --prefix --tail=-1 |
  grep -E "relay authenticated|at capacity"
```

The same label selector, `-l app.kubernetes.io/component=gateway`, appears in both commands and chooses the tunnel's pods. The runbook treats `mcp-tunnel` as the part to substitute: an install with another install name uses that name instead.

## Out of scope

These checks don't reveal the path to Anthropic, and a client that bypasses the proxy passes them. The tunnel client's `doctor` command covers the path in a separate runbook. Mismatched output is routed to the cases under Check the connection.